**Extra input tokens after leaving Claude Opus 4.1**

In a multi-turn Messages API conversation, input token counts can include something new once you move from Claude Opus 4.1 to Claude Opus 5.6. The older model removes prior turns' reasoning, whereas Claude Opus 5.6 keeps it in context and counts it toward input. The content responsible is the set of thinking blocks from earlier turns.